Organization admins on Claude Platform can create every type of Developer API key, the secret used to call Claude:

- **Service account keys:** no other role can create these.
- **Personal keys scoped to the organization:** organization developers can create these too.
- **Personal keys scoped to one workspace, and legacy workspace keys:** an admin holds the Workspace Admin role in every workspace, and that role allows both.